# Decision Guide: When to Use Anthropic's brand-guidelines Skill

The brand-guidelines skill is defined in `skills/brand-guidelines/SKILL.md` in the anthropics/skills repository on GitHub, in a file titled "Anthropic Brand Styling". The file opens with this metadata:

```yaml
---
name: brand-guidelines
description: Applies Anthropic's official brand colors and typography to any sort of artifact that may benefit from having Anthropic's look-and-feel. Use it when brand colors or style guidelines, visual formatting, or company design standards apply.
license: Complete terms in LICENSE.txt
---
```

**Should the artifact look like Anthropic's?** If it would benefit from Anthropic's look-and-feel, the skill fits, since the colors and typography it supplies are Anthropic's official ones.

**Does the task involve design standards?** The description calls for the skill when brand colors or style guidelines, visual formatting, or company design standards are in play.

**Are the brand fonts installed?** Anthropic's typography in the skill is Poppins for headings and Lora for body text. If the system already has both, the skill uses those installed copies.

**What if the fonts are absent?** The skill remains usable, and nothing has to be installed. Arial automatically replaces Poppins in headings, and Georgia automatically replaces Lora in body text.

**Is installing them worthwhile?** The skill advises having Poppins and Lora pre-installed in the environment for best results. That step is a recommendation and not a requirement.